**Q: My source files run long. Can Claude ask for just a slice through the text editor tool instead of the whole thing?**

It can, by adding the optional `view_range` parameter to a `view` call on `str_replace_based_edit_tool`. The value is an array of two integers: the start line and the end line. Counting begins at 1, so the first line of the file is line 1.

```json
{"command": "view", "path": "primes.py", "view_range": [16, 22]}
```

Setting the end line to -1 means reading on to the end of the file, as in `[24, -1]`. The parameter applies only when the path is a file, never a directory. Prepending line numbers to your `view` results is optional in general but essential for `view_range` to target the right sections.